In a warehouse inventory agent, the saved stock file has the text `Status: low` on several lines. The developer's home-made edit routine changes the first match that it finds, and the wrong item gets updated.

The Claude API memory tool, whose file commands are run by the application's own handler, specifies stricter behavior for `str_replace`, the command that swaps `old_str` for `new_str` in a file. The text in `old_str` must appear verbatim and exactly once. Otherwise the handler leaves the file unchanged and returns a message that begins "No replacement was performed".

The message has two forms. When nothing matches, it says that `old_str` "did not appear verbatim in {path}." When several places match, it reports "Multiple occurrences of old_str", lists their line numbers, and ends with "Please ensure it is unique". For the stock file, the handler would send the second form.